An event-ticketing company has just set up Claude Platform on AWS in an account it had already linked, and an engineer wonders whether to ask Anthropic to unlink and start again. A refresh is the tool for this. In Anthropic's Verification Portal, open the account on the **Linked accounts** page and click **Refresh**. The portal verifies the account again and links its new Claude Platform organization to the company's own. The same applies when Claude Models on Google Cloud (Anthropic managed) is set up after a Google Cloud project was linked.

Two conditions apply. You can't undo the new link yourself, so check for reasons to wait first, exactly as before an initial link. And the button shows only for an AWS account or Google Cloud project that was linked through the "Link a cloud account" steps.